**Question:** I assumed Claude Pro was monthly only when you buy it through the Android app. I'd rather pay yearly. Is that an option, and at what point do I pick it?

**Answer:** Annual billing is available there. When you sign up in Claude for Android through the "Want more Claude?" card in Settings, you tap "Upgrade," then "Pro," and the next step asks you to choose monthly or annual billing. Make your choice and tap "Get Pro plan." If Settings shows a "Claude Pro" card instead, its "Get Pro plan" button goes straight to the payment instructions without this choice step.